**`bashEditDiffEnabled`**

`bashEditDiffEnabled` is a managed setting that, when true, gets every file diff for Bash commands on Claude Code's self-hosted runner. It matters from version 2.1.330, which changed Bash commands on the runner to skip the file diff when nothing needs it. As a result of that change, transcripts can lack the diff.

```json
{ "bashEditDiffEnabled": true }
```